Afraid that capped jobs vanish once the money runs out, the developer of a tabletop-campaign recap tool copies every transcript into her own database the moment a job pauses.

That race is unnecessary. Managed Agents sessions (beta) are stateful resources, and their transcripts persist until you delete them. A session that reaches its session budget, the hard dollar cap, pauses and goes idle rather than terminating. Clearing out old transcripts is the developer's own step.

The data-handling status of session budgets is as follows. They are not eligible for zero data retention (ZDR), except for self-hosted Managed Agents under Legacy ZDR. They are also not eligible for HIPAA, which holds for all Managed Agents sub-features. This handling applies to three endpoints: `/v1/agents`, `/v1/sessions` and `/v1/environments`.